**Q: I think oc-status dumps all the week's outside counsel emails into one big file. Is that how it works?**

No, it writes one email per file. The oc-status skill in the litigation-legal plugin (anthropics/claude-for-legal) saves each draft status request in a folder named for the date, with the matter's slug, its short identifier, as the filename:

```
~/.claude/plugins/config/claude-for-legal/litigation-legal/oc-status/[YYYY-MM-DD]/[slug].md
```

The same dated folder also gets a run summary:

```
~/.claude/plugins/config/claude-for-legal/litigation-legal/oc-status/[YYYY-MM-DD]/_summary.md
```

That `_summary.md` file records what ran, what was skipped and why. A run that drafts for several matters leaves a separate markdown file for each of them, along with the one summary.